Before recommending a feedback-analysis add-on to his colleagues, an IT coordinator at a language school wants to know how much it contains and what its parts are called. The Claude marketplace listing for Unwrap, a plugin for searching and analyzing customer feedback, answers this under a heading called "Tools," where it names 24 tools. Five of them are:

```
get_started
list_views
list_feedback_integrations
plot_chart
leave_feedback
```

The other 19 have names that refer to segments, filters, groups, feedback entries, documentation, focus areas and support data. The listing gives the tools by name only, without a description or parameters for each one, so the coordinator can report the count of 24 and the exact names from claude.com/marketplace/plugins/unwrap.